**Diagnosing a Safety Cases API 400 by its reach**

A 400 error from the Safety Cases API leads to different checks depending on which requests receive it. When every request fails this way, verify two things: the Compliance API is turned on, and each request includes the `anthropic-version` header. When the failing request is a message read, that is, a request to read a flagged message, inspect `error.details.error_code` in the response to learn the cause.